# How to Remove a Docker Compose MCP Tunnel You No Longer Need

These steps decommission an MCP tunnel on Claude Platform (research preview) that runs under Docker Compose, and they clear out its stored credentials. They cover a planned shutdown. Claude Enterprise users have a separate removal procedure.

## 1. Stop the tunnel stack

```bash
docker compose down
```

The plain form is the one for a normal teardown. The variant `docker compose down --timeout 0` belongs to the response to a suspected breach. For comparison, a Helm deployment runs `helm uninstall mcp-tunnel -n mcp-tunnel` in either situation.

## 2. Archive the tunnel

Open the **MCP tunnels** list in the Claude Console and archive the tunnel there. Archiving has two effects: the tunnel token is invalidated and the domain is detached. A tunnel can also be archived over the API.

## 3. Remove the stored credentials

Check what each location holds before deleting anything:

- `data/` holds the private keys and certificates.
- `data/tunnel-token` holds the tunnel token if the tunnel was set up through the programmatic flow.
- Your shell environment holds the tunnel token if you followed the manual flow.
- `config/` and `docker-compose.yaml` hold no secrets.

Delete the credential files:

```bash
sudo rm -rf data
```

This command acts on `data/` only, so a token from the manual flow is not among the files it deletes. Whether to keep `config/` and `docker-compose.yaml` is your choice: retain them if you plan to re-provision, or remove them along with the rest.